Olumide supports Windows laptops at an insurance broker, where Claude Desktop's settings have always lived in per-user policy. Analysts connect over SSH to Linux hosts that now hold preinstalled copies of the remote server and Claude Code. He wants to add one machine-wide value to switch the laptops over and leave the per-user settings where they are.

Doing that would drop the existing settings. The key `sshHostProgramsPreinstalled` belongs in machine policy, and on Windows devices it is written as a `REG_DWORD` of `1`. A value in machine policy (`HKLM`) makes Claude Desktop ignore user policy (`HKCU`) entirely. Olumide must first move every Claude Desktop key from `HKCU` to `HKLM`, and then add `sshHostProgramsPreinstalled` beside them. He starts with one pilot laptop, tells users in advance, and chooses a time with no running work on the hosts, because turning the key on interrupts that work.